Key validation through the Claude Platform Admin API is the step that follows an `external_key.failed` or `external_key.recovered` organization webhook event (beta). Return `2xx` to the event first. Then send this request, with the event's `data.id` as the ID and an Admin API key or an `org:admin` token as the credential:

```
POST /v1/organizations/external_keys/{external_key_id}/validate
```

If the response's `status` is `failure` and the `error` message says to try again, do what it says and validate again. Any other `failure` message means looking up the fix in CMEK (customer-managed encryption key) troubleshooting.